**Printing a subagent's messages until it goes idle (Python, Managed Agents beta)**

To print what one agent says in a Claude Managed Agents multiagent session and exit once it awaits input, handle two event types on its thread. The agent's words come in `agent.message` events, inside content blocks of type `text`. The cue to leave the loop is `session.thread_status_idle`. In the Python SDK, those events come from `client.beta.sessions.threads.events.stream`, used in a `with` block:

```python
with client.beta.sessions.threads.events.stream(thread.id, session_id=session.id) as stream:
    for event in stream:
        if event.type == "agent.message":
            for block in event.content:
                if block.type == "text":
                    print(block.text, end="")
        elif event.type == "session.thread_status_idle":
            break
```